# Self-check quiz: handling Claude's thinking titles

Thinking titles are brief status lines that the Claude Messages API streams during reasoning when `thinking.display` is `"titles"`. They are in beta and need the `thinking-display-titles-2026-12-01` header.

**1.** A developer plans to switch an icon whenever a title starts with "Outlining". Is this sound?

**2.** Before the next turn, an app strips the titles out of the returned thinking blocks because users have already seen them. What should it do?

**3.** Which field of a Managed Agents agent turns titles on?

**4.** Are titles eligible for zero data retention? For HIPAA readiness?

**5.** What happens when a HIPAA-enabled organization sends the titles header but sets another display value?

## Answers

**1.** No. Titles are for display and should not be parsed. How they are phrased, how many there are and which language they use can all change.

**2.** It should return the blocks exactly as received. Blocks produced with `"titles"` act like any other `thinking` block, and the usual rules for sending thinking blocks back apply to them.

**3.** None does. Agents have no `thinking` field and therefore no display setting, so titles exist only on the Messages API. Session events report an agent's progress.

**4.** They are eligible for zero data retention, subject to restrictions on Covered Models. They are not eligible for HIPAA readiness.

**5.** The request returns a 400 error, because the header alone triggers it in such an organization. The fix has two parts: omit the header, and use a display value other than `"titles"`.